**Reviewing a tunnel proxy config before deployment**

Two checks belong in a review of a Claude Enterprise MCP tunnel's proxy config. First, look at each target. An MCP server that doesn't require OAuth should not have a route, and the only other permitted target is the authorization server of a routed MCP server, when sign-in needs it. Second, look at the address ranges. They should be as narrow as possible while still covering every routed server, which guards against server-side request forgery. On Docker Compose, those ranges go under `upstream.allowed_ips` in `config/mcp-proxy.yaml`.